**Q: Anthropic picked the default effort, so surely the default is the recommended level for my app?**

Not necessarily. Effort sets how many tokens Claude spends on a response, and the best practice is to state the level yourself, in `output_config.effort` for Messages API requests. One reason is that defaults vary from model to model. The other is that the right starting level depends on the model and the workload together.

Claude Sonnet 4.6 shows the gap: it defaults to `high`, yet `medium` is the recommended level for most applications, and setting effort explicitly avoids unexpected latency. Claude Sonnet 5.5 also defaults to `high` on the Claude API, but chat and other latency-sensitive work on it should start at `medium` or `low`.